Ines Marković has just taken over administration of Claude for a mid-sized architecture firm. Several colleagues have been collecting add-ons on their own, and she wants one inventory of every place those add-ons come from, whether the firm set it up or a staff member did.

The Claude API answers this with the List Plugin Marketplaces endpoint. A plugin marketplace is the place that Plugins live in, and this call lists them:

```
GET /v1/organizations/plugin_marketplaces
```

The result covers two groups: the organization's own marketplaces and its members' personal ones. Ines therefore doesn't need one request for company marketplaces and another for those that individual architects keep. The list is ordered newest first, so a marketplace that was added recently appears near the top, which is where she starts her review.